**Different endpoints on our MCP server pick the scopes for their 403 replies in different ways. Does it matter?**

It does. When a token lacks permission, the server's `insufficient_scope` challenge names scopes in the `WWW-Authenticate` header, and the way you choose them is your scope inclusion strategy. The Model Context Protocol (MCP) authorization specification (2026-07-28) says servers SHOULD apply that strategy consistently so that clients see predictable behavior.

Servers SHOULD also weigh the effect on users when deciding which scopes go into the reply, because misconfigured scopes may demand frequent user interaction. Choose one approach and use it everywhere. Whichever you adopt, a single challenge SHOULD contain all the scopes that the current operation requires.